**Q: Say I drop a file into a DM with my bot. How does it get from Discord to Claude Code with the Discord plugin, and what about files posted earlier?**

Nothing is downloaded automatically. When your message arrives, the `<channel>` notification lists each attachment's name, type and size. The assistant fetches the file only when it actually wants it, by calling:

```
download_attachment(chat_id, message_id)
```

That tool downloads all attachments of the given message to `~/.claude/channels/discord/inbox/` and returns file paths and metadata.

Older files follow the same path. The plugin's `fetch_messages` tool, which pulls recent channel history, marks messages that have attachments with `+Natt`, and the assistant can call `download_attachment` on those message IDs.